An indie developer's Mac app embeds Zoom meetings for book clubs, and it behaves unpredictably. Sometimes one event seems to trigger the same reaction twice, and sometimes the app does not react at all. He cannot find a pattern.

In the fast decision tree of the Meeting SDK macOS runbook, part of the Zoom plugin (a partner-built Claude plugin in `anthropics/knowledge-work-plugins`), random event behavior points to listeners that were attached multiple times or detached too early. A listener is a handler that the app registers to receive SDK events.

He searches for every place the app attaches or removes a listener. The same runbook places handler registration in the first lifecycle step, together with SDK initialization, and places listener removal in component or app teardown, so he compares his code against those two points.